To get schema-shaped JSON from Claude in Python, describe the schema as a Pydantic `BaseModel` class and hand that class to the request alongside `model`, `max_tokens` and `messages`. In the Anthropic Python SDK, the argument that receives the class is `output_format`, and the method that accepts it is `client.messages.parse()`. This is how the SDK requests structured outputs.

```python
from pydantic import BaseModel


class APIError(BaseModel):
    code: str
    detail: str


client = Anthropic()
response = client.messages.parse(
    model="claude-opus-5-6",
    max_tokens=1024,
    output_format=APIError,
    messages=[{"role": "user", "content": "Write an error for an invalid email."}],
)
```